`CMA_LOGGING__LEVEL` is the environment variable for the `logging.level` setting of a self-hosted Claude Managed Agents server, and its name shows the general pattern. The name opens with `CMA_` and continues with the key in capital letters, where two underscores stand in for each dot. A dot marks one level of nesting in the YAML file, so `server.addr`, the `addr` key inside the `server` section, maps to `CMA_SERVER__ADDR`. Most settings have a variable of this form. A setting labeled "File only" has none.